**Having Claude tidy or create files on your own machine**

To get a request like "Organize my Downloads folder by file type and date" carried out on your computer, Claude first needs access to that folder. It then sorts the files in place, and you see the outcome in the folder itself; it can also read files there and create new ones. You grant this access in Claude Desktop, and the app has to stay open for Claude to reach local files. The capability comes with unified Claude, the merged chat and Cowork experience (Pro, Max, Ultra, and Team or Enterprise where **Chat and Cowork unified** is on).